**We delegate Claude-in-Slack channel setup through roles. When a role's channel list gets edited, can I tell from the Compliance API whether it grew or shrank?**

Yes, by comparing two numbers on the `ccr_role_channel_assignment_updated` activity in `GET /v1/compliance/activities`. This activity is emitted when an org owner or admin sets or replaces the list of Slack channels that holders of an RBAC (role-based access control) role may configure through the delegated Claude-in-Slack channel-manage surface. `previous_channel_count` is how many channels were assigned before the write, and `channel_count` is how many are assigned after it. If an entry shows a `previous_channel_count` of 3 and a `channel_count` of 5, the role's list ended up two channels longer.